A ticket-triage service on Claude Haiku 4.5 works through long queues, and its history keeps growing. The developer wants old context summarized automatically without changing models.

The choice of API decides whether that works. Compaction replaces older conversation content with a summary. Through the Messages API, where threshold compaction is enabled with a `compact_20260112` edit, Claude Haiku 4.5 isn't listed as supported. Managed Agents does list it. On the Claude API, Claude Platform on AWS and Claude Models on Google Cloud (Anthropic managed), compaction in Managed Agents is in beta and covers every model that the platform's Messages API supports, plus Claude Haiku 4.5.

That leaves two routes. The service can keep Haiku 4.5 and run on Managed Agents, where compaction is always on. It can also stay on the Messages API and move to Claude Haiku 5.5, which all three platforms list for threshold compaction.